**What `ANTHROPIC_AWS_WORKSPACE_ID` replaces**

In the Anthropic PHP SDK, `ANTHROPIC_AWS_WORKSPACE_ID` is an environment variable that stands in for a constructor argument. An application can set it instead of writing this, where `$workspaceId` holds the workspace ID:

```php
$client = new Anthropic\Aws\Client(workspaceId: $workspaceId);
```

The variable applies to `Anthropic\Aws\Client`, the client for Claude Platform on AWS. That client is available in beta, and it requires the package `aws/aws-sdk-php` as a soft dependency whichever way the workspace ID is supplied.